A FedRAMP High authorized environment is how Anthropic delivers its desktop offering for public sector teams. The software that arrives through that environment has the same base as the application used by Anthropic's commercial customers, according to the company's announcement of July 7, 2026. That offering is named Claude for Government Desktop, and the announcement put Claude Code and Claude Cowork into it in public beta.